**Q: Getting `CONNECT tunnel failed, response 403` from `curl` in a Claude Code cloud session, and Chrome shows `net::ERR_TUNNEL_CONNECTION_FAILED`. What should I look at?**

Check the network access setting of the cloud environment that the session runs in, and confirm that it allows the host you're trying to reach. That check applies to both messages in an Anthropic-hosted session, where outbound internet traffic from the VM passes through an HTTP/HTTPS security proxy.

As an example, the **Default** environment uses **Limited** network access, under which sessions reach package registries and other allowlisted domains. With **Limited** selected, the **Allowed domains** field is where you add another host.